**`disableAutoUpdates` and SSH hosts (Claude Desktop on 3P, offline installer)**

`disableAutoUpdates` is the Claude Desktop on third-party (3P) setting that turns off automatic updates when set to `true`. In a deployment made with the offline installer, it also affects SSH remote sessions. Claude Desktop puts two programs on a session's host, the remote server and the Claude Code engine, and their version follows the Claude Desktop version. With the setting in place, both programs change on the hosts only when the administrator distributes a new installer.